Findings from a review in Anthropic's Engineering plugin are sorted into two tables. One records file, line, issue and severity under Critical Issues; the other records file, line, suggestion and category under Suggestions. A Summary of 1-2 sentences on the changes and overall quality comes before them, while What Looks Good and Verdict follow. This five-part markdown layout is the output template of the code-review skill in anthropics/knowledge-work-plugins, and it opens with this heading:

```markdown
## Code Review: [PR title or file]
```